**`SharingStatus`: pause, resume, content and audio values**

Besides its values for starting, stopping and viewing a share, the Zoom Meeting SDK's `SharingStatus` enum has five more, according to the Windows guide in the Zoom plugin of anthropics/knowledge-work-plugins. `Sharing_Pause` and `Sharing_Resume` report that sharing paused or resumed. `Sharing_ContentTypeChange` reports a changed content type. `Sharing_SelfStartAudioShare` and `Sharing_SelfStopAudioShare` report a started or stopped audio share.

```cpp
Sharing_Pause,               // Sharing paused
Sharing_Resume,              // Sharing resumed
Sharing_ContentTypeChange,   // Content type changed
Sharing_SelfStartAudioShare, // Started audio share
Sharing_SelfStopAudioShare   // Stopped audio share
```